**Besides the new UI state stuff, what's already on the `context` object my action handler receives in the claude-agent-sdk-demos email agent?**

That object is `ActionContext`. The UI State and Components Specification for the email agent in `anthropics/claude-agent-sdk-demos` lists seven existing members before it adds `uiState`: `emailAPI`, `callAgent`, `notify`, `log`, `sendEmail`, `addUserMessage` and `addAssistantMessage`. Treat these as a partial list, because the interface is shown with more members left out. `callAgent` resolves to a `StructuredOutput`, and the data argument of `log` is optional. The TypeScript signatures are:

```typescript
interface ActionContext {
  emailAPI: EmailAPI;
  callAgent: (options: AgentOptions) => Promise<StructuredOutput>;
  notify: (message: string) => void;
  log: (message: string, data?: Record<string, unknown>) => void;
  sendEmail: (params: SendEmailParams) => Promise<void>;
  addUserMessage: (content: string) => void;
  addAssistantMessage: (content: string) => void;
  // ... etc
}
```